Every change request at an optometry booking vendor needs a rollback section, and the engineer filling one out for Anthropic's healthcare configuration doesn't know what to write there or under "scope."

For HIPAA readiness on Claude Models on Google Cloud (Anthropic managed), the rollback entry is "none." After it's enabled, the configuration is permanent and an administrator can't disable it. The scope entry is the whole organization. It also doesn't carry over from another Anthropic organization, so having it enabled elsewhere in the company changes nothing here.

Because there is no undo, the checks belong before the change. He compares the features that his product uses against the feature eligibility table and reads what HIPAA readiness does not cover. The HIPAA Implementation Guide at `https://trust.anthropic.com/resources` gives requirements, covered features, and what to confirm with the Anthropic account representative.